A freelance developer is building a scheduling app that lets clients sign in with their Zoom accounts. After a user approves access, the step that should send them back to the app fails with a four-digit error number, and she wants to know what it means.

The partner-built Zoom plugin for Claude, in Anthropic's knowledge-work-plugins GitHub repository, has an OAuth skill with a troubleshooting page on redirect URI issues. OAuth is the authorization flow, and the redirect URI is the address that the user returns to afterward. That page states that common Zoom OAuth error codes fall in the range 4700-4741, so she can check whether her number is among them.

The page does not explain individual codes. For details on a specific error, it points to the skill's complete error reference, `../references/oauth-errors.md`, where she should look up her code.